**The tool call test passes on our Argo CD-managed Claude Enterprise MCP tunnel now that the domain is right. Auto sync back on straight away?**

Wait until the credential cleanup is done. Restoring the Argo CD settings is the last step of a domain or ID correction, and it comes after the unused credentials are revoked. At that point, put two things back: the `setup.skip` value that you recorded before setting it to `false`, and automated sync.

Automated sync was switched off at the start because it deploys each edit immediately, while the procedure has you edit `tunnel.domain` or `tunnel.id` without deploying yet. For a research preview tunnel, this procedure applies only on release 3.0.0 or later.